A tutoring program coordinator would never make up a whole project, yet she is tempted to round her enrollment up in a grant application. The drafting reference of the grant-rfp-writer skill, in Anthropic's Small Business plugin, says the realistic honesty failure is small rather than a bold lie. It lists five forms:

- "Served over 500 students annually" when the real figure is 380
- A staff bio saying "certified" when the certification lapsed
- A partnership listed before the partner agreed
- A past contract described at a scope slightly larger than it was
- An outcome percentage nobody can source

The reference notes that every one of those is checkable, and several of them get checked. The coordinator therefore reports the real enrollment figure and reviews her bios, partners, contract descriptions and percentages for the same slips.